Tomás, a backend developer at a logistics firm, is building an internal page that shows who works in each of several Workspaces. He is unsure where in the request he should say which Workspace he means, and has been looking for a query option to do it.

With List Workspace Members, a beta organization endpoint of the Claude API, the choice of Workspace goes in the URL path. The endpoint has one path parameter, `workspace_id`, a string holding the ID of the Workspace whose members are wanted. An example of such an ID is `wrkspc_01AbCdEfGhJkLmNpQrStUvWx`. Tomás stores the ID in a shell variable and places it between `workspaces/` and `/members`:

```bash
curl https://api.anthropic.com/v1/organizations/workspaces/$WORKSPACE_ID/members \
    -H 'anthropic-version: 2026-10-21' \
    -H "Authorization: Bearer $ANTHROPIC_API_KEY"
```

The query parameters `limit`, `after_id` and `before_id` only control paging.